**Letting a Go tool loop finish on its own**

Not every Go caller wants to inspect the messages Claude produces between tool calls. For those that don't, the Anthropic Go SDK's beta tool runner can go through the whole exchange and give back only the last message. Pass the tools first, then nest the request fields in `BetaMessageNewParams` inside `BetaToolRunnerParams`. The method that completes the loop is `RunToCompletion(ctx)`, and its `err` needs checking. Here `calculateSum` is a tool defined elsewhere.

```go
client := anthropic.NewClient()
ctx := context.Background()
runner := client.Beta.Messages.NewToolRunner(
	[]anthropic.BetaTool{calculateSum},
	anthropic.BetaToolRunnerParams{
		BetaMessageNewParams: anthropic.BetaMessageNewParams{
			Model:     anthropic.ModelClaudeOpus5_6,
			MaxTokens: 1024,
			Messages: []anthropic.BetaMessageParam{
				anthropic.NewBetaUserMessage(anthropic.NewBetaTextBlock("What's 15 + 27?")),
			},
		},
	},
)

finalMessage, err := runner.RunToCompletion(ctx)
if err != nil {
	log.Fatal(err)
}
for _, block := range finalMessage.Content {
	if textBlock, ok := block.AsAny().(anthropic.BetaTextBlock); ok {
		fmt.Println(textBlock.Text)
	}
}
```